**Q: I use Cowork for nearly everything. When would the Claude add-in in Office actually be the better pick?**

Pick Claude inside Microsoft 365 when your work is happening in the Office files themselves. Two signs point that way. The first is editing in place: revising the Word document, Excel workbook or PowerPoint deck that you already have open. The second is carrying context from one app to the next, such as moving from a memo in Word to the numbers behind it in Excel. Claude Cowork remains the tool for work that gathers from many sources and finishes in a deliverable.